**Questions and answers on the rules of Claude for Manufacturing onboarding**

*Why does the interview quote my own documents back to me?*
The `onboarding` skill of the Claude for Manufacturing plugin collects documents at Step 2. When one of them already answers a later question, Claude is instructed to pose it as "confirm or correct" and to name the file. Users are never made to type again what they have just supplied.

*If Claude can read a file's headers, why must I confirm each export?*
Headers give Claude an inference about what an export contains, and the skill does not allow that inference to stand alone. You confirm every file. The stated reason is that "A file identified wrong is worse than a file not identified, because it will be joined."

*Why is Sites group 6 and not the final group?*
Three groups depend on the site: time configuration (group 4), vocabulary and report depth (group 5), and the capability profile and machining data (group 7). The skill also directs Claude to ask whether the company has more than one plant before capturing any value that differs between plants.

*How do the group numbers relate to the skill's files?*
They line up with the step numbers in `SKILL.md`, so group 2 is Step 2.

*Where are the longer topics written up?*
The document drop, which is group 2, is described in `document-intake.md`. Time configuration, group 4, has `time-config.md`. Connector options belong to Step 12 and appear in `connector-options.md`.